Engineers at a moving company have been typing "and add tests, please" at the end of every request to their coding agent. The rule belongs in the agent's standing instructions, its system prompt. With Claude Managed Agents in the Ruby SDK, one call changes it:

```ruby
updated_agent = client.beta.agents.update(
  agent.id,
  version: agent.version,
  system_: "You are a helpful coding agent. Always write tests."
)
puts "New version: #{updated_agent.version}"
```

The agent ID comes first, as a positional argument. The agent's `version` is passed along with the field being changed, which here is `system_:`, spelled with a trailing underscore to avoid shadowing `Kernel#system`. Because agents are immutable per version, the change creates a new version, and the returned object's `version` holds it. The team can put that value in the `version:` of the `agent:` hash when calling `client.beta.sessions.create`.